**My code reads `id` from the External Storage delete response like it does for everything else. Is that the right field?**

Switch to `external_storage_id`. In the `BetaDeletedExternalStorage` object that the Claude API's beta Delete External Storage endpoint returns, `id` is marked deprecated, and `external_storage_id` is the field you're meant to use. The change is low-risk because `id` always carries the same value, as this response shows:

```json
{
  "id": "estrg_01SDCCSbTxrXDpWc1phhtcfK",
  "external_storage_id": "estrg_01SDCCSbTxrXDpWc1phhtcfK",
  "type": "external_storage_deleted"
}
```

Both fields hold the ID of the storage you deleted with `DELETE /v1/organizations/external_storage/{external_storage_id}`, so swapping the field name won't alter what your code receives.